You can work on a feature in one terminal while Claude fixes a bug in another, provided the two sets of edits stay apart. Claude Code separates them with git worktrees: each is its own checkout on its own branch. One prerequisite applies, namely that the repository already contains a commit, since worktrees are made from an existing one. Pass the `--worktree` flag and give each terminal's session a different name:

```bash
claude --worktree feature-auth
```